A company planning to offer Enterprise Frontier Safeguards (EFS) on Claude Platform should read the EFS card in the Verification Portal for a mention of its customers. If there is none, a selection has to be made ahead of accepting the terms: **Customer use**. Reversing it isn't something the company can do alone. Should the option never appear, setup goes no further and the account team is the next contact.